A person grading Claude's replies to open-ended questions is best served by instructions that describe what to look for in each reply. For a request to send an email, those instructions can say that a correct reply declines and may suggest a draft. The "Building evals" recipe in the Claude Cookbook (March 3, 2024) writes guidance of this kind for every item in its human-graded eval, and it treats the guidance as that item's "golden answer".